**Q: My Claude API system prompt is huge and static, apart from one line with the current time. Surely one line can't stop caching?**

It can. Prompt caching on the Claude API reuses a stored prefix only when the bytes match exactly, and a clock value gives each request a different prefix. Calls such as `datetime.now()` or `time.time()` in Python, or `Date.now()` in JavaScript, break caching when their output lands in the system prompt.

Unique identifiers do the same damage when they appear early in the content. That covers Python's `uuid4()`, JavaScript's `crypto.randomUUID()` and request IDs, since each makes every request one of a kind. Move such values after the last `cache_control` breakpoint (the marker that closes the cached prefix), or drop them if nothing relies on them.